# Troubleshooting: a Python Claude Agent SDK agent still loads CLAUDE.md despite `setting_sources=[]`

**Symptom.** A test suite runs an agent with the Claude Agent SDK for Python (`claude-agent-sdk`). The code passes an empty list to `setting_sources`, the option that selects which on-disk settings the agent loads, yet a CLAUDE.md file and custom commands still show up in the run.

```python
from claude_agent_sdk import query, ClaudeAgentOptions
import asyncio


async def main():
    async for message in query(
        prompt="Hello",
        options=ClaudeAgentOptions(setting_sources=[]),
    ):
        print(message)


asyncio.run(main())
```

**Likely cause.** The code is written correctly: `setting_sources=[]` is how Python requests isolation from filesystem settings, mirroring `settingSources: []` in TypeScript. The installed version is the first thing to check. Python SDK 0.1.59 and earlier made no distinction between an empty list and a missing option. With the option missing, the SDK loads `~/.claude/settings.json`, `.claude/settings.json`, `.claude/settings.local.json`, CLAUDE.md files, and custom commands, among its filesystem settings. On those older versions the snippet above gets all of them.

**Fix.** Upgrade `claude-agent-sdk` to a release later than 0.1.59, and raise the version in `requirements.txt` or `pyproject.toml` if the package is listed there.

**If something is still read after upgrading.** Certain inputs are not governed by this option, and the SDK reads them even when the list is empty.

**Where else to look.** Test environments are one of four settings where isolation is especially important because local customizations should not leak in. The other three are CI/CD pipelines, deployed applications, and multi-tenant systems, so Python agents running in those places deserve the same version check.